**Setting `trigger` for threshold compaction on Claude Haiku 5.5**

`trigger` sets the token threshold for compaction at a token threshold, and its default is 150,000. With Claude Haiku 5.5 on the Messages API, that default lies above 100,000 tokens, the prompt size past which every token of a request costs 5 times as much. Set `trigger` a little below 100,000 minus the prompt's largest growth between requests. In Anthropic's test with 10,000-token turns, a trigger of 90,000 cost 70% less per request than the default.